# Span Nesting and Trace Context for the Claude API

An OpenTelemetry trace is a tree of spans, each describing one operation. When an application calls the Claude API, the aim is usually a single tree in which the API's work appears beneath the application step that caused it. Python code reaches that result in one of two ways, depending on whether it uses the Anthropic SDK.

## With the Anthropic Python SDK

Placement is the whole technique: call the SDK from inside a span of your own. The resulting tree has the application span on top, the SDK span within it, and the API span within the SDK span. In the following code, `client` is an `Anthropic` client and `session` is an existing session in the beta sessions API:

```python
from opentelemetry import trace

tracer = trace.get_tracer("my-service")

with tracer.start_as_current_span("summarize_issues"):
    client.beta.sessions.events.send(
        session.id,
        events=[{"type": "user.message", "content": [{"type": "text", "text": "Summarize the open issues"}]}],
    )
```

`start_as_current_span` makes `summarize_issues` the active span for the duration of the block.

## Without the SDK

Raw HTTP code, or code that uses some other client, passes the link along itself. The link is the trace context of the active span, and it travels in a request header named `traceparent`. A propagator writes that header into the dict of request headers:

```python
import os

from opentelemetry.trace.propagation.tracecontext import TraceContextTextMapPropagator

headers = {
    "x-api-key": os.environ["ANTHROPIC_API_KEY"],
    "anthropic-version": "2026-10-21",
    "content-type": "application/json",
}
TraceContextTextMapPropagator().inject(headers)
```

The first three entries supply the API key, the API version and the content type. After `inject(headers)` runs, the dict also carries `traceparent` for whichever span is active, and the request is sent with those headers.